Hassan is teaching himself to program and has a script that returns the wrong total. He pastes five lines into Claude, learns that the problem may lie in a function he left out, pastes that function, and then discovers that a third piece matters as well. Each round uses up part of his plan's limit.

When asking for debugging help or a code review in the Claude apps, the recommended practice is to put the entire relevant code snippets into one message. Claude then sees the pieces together, and fewer exchanges are needed.

Hassan collects the function that computes the total, the code that calls it and the helper that it depends on. He sends all three at once with his question. He leaves out unrelated files, since message length is also among the factors that affect usage limits.